How hard it is to test an application on the Claude API depends on whether its steps are known. If Claude is choosing how to use its tools, the developer frequently can't tell which sequence will run, so instrumentation, testing and evaluation become more difficult; that is a downside of agents. If every call to Claude is laid out beforehand, each exact step is known and evaluation is far easier; that is a benefit of workflows.